**The `required` array in the `get_quote` schema**

`required` lists the mandatory arguments inside a tool's `input_schema`, the part of a Claude API tool definition that declares inputs. For the `get_quote` tool in Anthropic's Python car insurance chatbot, it names all five properties. `make` and `model` are typed `"string"`, while `year`, `mileage` and `driver_age` are typed `"integer"`. Every property also has a brief description.

```python
input_schema = {
    "type": "object",
    "properties": {
        "make": {"type": "string", "description": "The make of the vehicle."},
        "model": {"type": "string", "description": "The model of the vehicle."},
        "year": {
            "type": "integer",
            "description": "The year the vehicle was manufactured.",
        },
        "mileage": {"type": "integer", "description": "The mileage on the vehicle."},
        "driver_age": {
            "type": "integer",
            "description": "The age of the primary driver.",
        },
    },
    "required": ["make", "model", "year", "mileage", "driver_age"],
}
```